A freelance financial writer is ready to run a document tutorial and has to choose how to prove who she is: paste in a key, or sign in interactively. The knowledge-wiki quickstart in the anthropics/claude-quickstarts repository accepts both, and its `skill.md` says to pick whichever the organization uses. One way is to export an API key:

```bash
export ANTHROPIC_API_KEY=...
```

The other is an interactive login with the ant CLI:

```bash
ant auth login
```

The login route needs ant version 2.0 or later, which `ant --version` prints. It stores a profile, a saved credential that the Anthropic SDK finds on its own, so the notebook's `Anthropic()` client needs no credential arguments. She should use one method only, because `skill.md` warns that an exported key silently shadows a profile.